**Anthropic Java SDK tool class: hide a public field, expose a private one?**

*My tool class has a public helper field that isn't a parameter, and a non-public field that is. How do I control which ones end up in the schema?*

Use one annotation for each direction. The Anthropic Java SDK generates a JSON schema for a tool's parameters from the class you pass to `addTool()` on the beta `MessageCreateParams` builder, and these two annotations adjust its contents:

* `@JsonIgnore` leaves a `public` field or getter method out of the generated schema.
* `@JsonProperty` brings a non-`public` field or getter method into the generated schema.

In your case, the public helper field gets `@JsonIgnore` and the non-public parameter gets `@JsonProperty`. Both annotations apply to getter methods as well as fields.